**The Allotrope Simple Model hierarchy, from root to result**

Anthropic's bio-research plugin, in the GitHub repository anthropics/knowledge-work-plugins, includes a skill called instrument-data-to-allotrope. One of the skill's reference files, the Field Classification Guide, helps decide where each field of raw instrument output belongs when it is mapped to the Allotrope Simple Model (ASM) structure. The guide begins by laying out ASM as a set of nested documents.

At the root is a `<technique>-aggregate-document`, where `<technique>` is a placeholder for the measurement technique. The root has three kinds of children. The `device-system-document` carries instrument hardware information, the `data-system-document` carries software and conversion information, and the array `<technique>-document[]` carries the data for each run or sequence.

Each `<technique>-document` names the `analyst`, the person who performed the analysis, and then splits its data across three aggregate documents.

The first is the `measurement-aggregate-document`. It holds `measurement-time`, aggregate-level metadata, and an array `measurement-document[]` with the individual measurements. Inside every measurement document are a `sample-document`, a `device-control-aggregate-document` and the measurement fields themselves.

The second is the `processed-data-aggregate-document`. Its entries, `processed-data-document[]`, each pair a `data-processing-document` with the processed results.

The third is the `calculated-data-aggregate-document`, which contains `calculated-data-document[]` entries.

In this layout, hardware and software details sit directly under the root, beside the per-run array. Sample details and device control settings sit much deeper, within an individual measurement document.